**Q: The API claims thinking is disabled, but I never disabled it! I'm sending `thinking: {"type": "between_tools"}` to Claude Sonnet 5.5 along with an effort system message.**

On Claude Sonnet 5.5, `between_tools` is the setting that triggers this error. Pairing it with per-message effort, the beta that changes the level through a `system` message, produces a 400 stating that effort cannot change when thinking is disabled, even though you never sent the word "disabled". Two fixes let effort vary. Drop the `thinking` field from the request entirely, or switch it to adaptive:

```json
{"thinking": {"type": "adaptive"}}
```

Keep sending the `mid-conversation-output-config-2026-07-01` beta header in either case.